# Decision guide: which credentials to fetch from a vault

Two optional arguments of the `anthropic_beta_vault_credentials` data source, part of the Anthropic Terraform provider (public beta), determine what lands in its read-only `items` list.

**Are archived credentials needed?**
If not, leave `include_archived` out, because this Boolean defaults to `false` and archived credentials are then excluded. If they are needed, set it to `true`. The `archived_at` attribute of each item tells the two groups apart: it holds the time of archiving, and it is null when the credential is not archived.

**Is the complete list needed?**
If so, leave `max_items` unset or set it to 0, since either choice fetches all items. To limit the fetch, give this Number argument the maximum count of items wanted.

**Which attribute identifies a credential?**
Use `id` for the unique ID, which looks like `vcrd_...`, or `display_name` for a human-readable name. Items also carry `vault_id`, `auth` (the authentication configuration), the RFC 3339 timestamps `created_at` and `updated_at`, and `metadata`, a Map of String of arbitrary key-value pairs.

The following configuration fetches every credential, archived or not, and outputs the IDs of the archived ones.

```hcl
variable "vault_id" {
  type = string
}

data "anthropic_beta_vault_credentials" "all" {
  vault_id         = var.vault_id
  include_archived = true
}

output "archived_ids" {
  value = [
    for c in data.anthropic_beta_vault_credentials.all.items : c.id
    if c.archived_at != null
  ]
}
```